The clearance skill of the ip-legal plugin in Anthropic's claude-for-legal repository includes one next step in every output, whatever its trademark triage found: a full clearance opinion from registered trademark counsel. The opinion is to be scaled to the investment the mark will carry. In the skill's words, "A mark you'll put on a product line and a Super Bowl ad carries more weight than a mark for a one-off pop-up."